**I'm new to sales. Where does a BDR fit in the process, and does Claude change that at Anthropic?**

A BDR, or business development rep, works at the very start of the sales process. John Albert, a BDR at Anthropic, describes the role in his August 7, 2026 article as having two motions: qualifying inbound demand, meaning interest that prospects bring to the company, and building outbound pipeline for the business. The position at the front of the process stays the same at Anthropic. What differs, according to Albert, is how the work gets started: "At Anthropic, those motions now run through Claude first." Both the inbound and the outbound sides of the job are covered by that statement.